Permission errors appear only when a cookbook publisher's unit-conversion agent is called by the lead editing agent. Started alone, the same helper works. The developer had given the helper its own IAM role with exactly the access it needs.

This is how Claude Managed Agents on Amazon Bedrock (beta) assigns roles. An agent's `execution_identity` names the IAM role that its own sessions run as, unless a session names another. When the lead agent acts as a coordinator and delegates to the helper as a subagent, the work happens in the coordinator's session, and subagents there run as the session's role. The role in the helper's own `execution_identity` isn't used.

Adding permissions to the helper's role therefore won't change the delegated runs. The access that the subagent needs has to be on the role that the coordinator's session runs as.